**Need the exact regex for lifting the category out of a Claude reply like `<intent>Order Tracking</intent>`. Python.**

Anthropic's ticket routing example uses the standard `re` module on `summary_and_intent`, the text of Claude's reply:

```python
import re

intent_match = re.search(r"<intent>(.*?)</intent>", summary_and_intent, re.DOTALL)
intent = intent_match.group(1).strip() if intent_match else ""
```

For your sample reply, `intent` ends up as `Order Tracking`. The first line captures whatever sits between the tags, and the second trims surrounding whitespace. To get the one-sentence summary, repeat the pair with the pattern `r"<summary>(.*?)</summary>"`. Note the `else ""` branch: if Claude's output lacks the tag, you get an empty string and no error is raised. This approach relies on a prompt that tells Claude to wrap the summary and the label in those tags.